Message threads carry a "not eligible" status for zero data retention (ZDR), and that status applies to the feature itself. They are a beta capability of the Claude Messages API in which the server briefly keeps the conversation so that later requests contain only new messages. Using them does not affect your use of other Claude Platform features that are ZDR eligible.